When a campaign aims to retain and engage customers, improved retention shows up as churn rate change and improved satisfaction as NPS or CSAT change. Interactions with the campaign's content give the engagement rate, expansion revenue is tracked as upsell/cross-sell revenue, and usage of promoted features is tracked as feature adoption. These are the retention/engagement metrics that Anthropic's marketing plugin lists in its campaign-plan skill.